One or two sentences is the length allowed for the tool description an agent reads, and those sentences should say two things: what the tool does and when to use it. This is a separate entry from the statement of what the user wants when the tool gets called. The guidance belongs to Anthropic's single-agent-loop-kit, a starter kit for moving from subagents toward one agent loop, where `skill/templates/tool_spec.md` labels the field "Description the agent sees."